An engineering manager at a logistics firm worries that an AI agent will finish planning a rewrite and start changing code while she is in a meeting. The code-modernization plugin for Claude Code addresses this in its `modernize-brief` command, which writes the Modernization Brief, the plan that the build commands later execute against.

Once the brief is written, the command directs Claude to present a summary and then stop: "write nothing further until the user explicitly approves". If the session supports plan mode, Claude is told to use it. The command calls this pause "the human control point" and states that "no objection" is not approval. Under those instructions, her silence during the meeting does not count as consent. Work is meant to resume only after she reads the summary and says outright that she approves.